**Does the absence of the not-scannable warning mean the scan will pass?**

*My check greps the validation report for `marketplace_sync_plugin_not_scannable`. No match means we're clear for content scanning, correct?*

No, a scan can end `errored` even though that warning never appeared. In the Claude Enterprise Plugins API, marketplace validation doesn't run the content scan. The warning is only validation's estimate that a plugin's files are too repetitive for the scan, which refuses a version whose files unpack to more than 50 times the stored archive's size (a limit Anthropic can change).

The reverse inference fails as well. The report includes the warning even for organizations that don't scan plugins, so seeing it doesn't show that scanning is on. Being a warning, it doesn't make `valid` false.